**Reference: Tools Provided by the Coursera Connector for Claude**

The Coursera connector for Claude provides six tools. Their names, in the order that the Claude marketplace listing gives them, are:

- `coursera_roleplay_practice`
- `search_courses`
- `search_videos`
- `search_hands_on_learning`
- `get_course_material`
- `coursera_learning_canvas`

Three of the six names begin with `search_`, two begin with `coursera_`, and one, `get_course_material`, begins with `get_`.

**What users can find**

With the connector in place, people can look for Coursera learning content without stepping out of their Claude conversation. The content types that the listing names are courses, short videos, hands-on projects, learning paths and certificates. The three search tool names, `search_courses`, `search_videos` and `search_hands_on_learning`, echo the first three items on that list.

**What users can practice**

The listing also describes a learning experience that follows discovery. In its words, users can "Bridge theory to practice in a safe environment and receive structured feedback to accelerate skill mastery, all without leaving the chat." Those claims about safety, feedback and faster mastery belong to the connector's listing. Among the six tools, `coursera_roleplay_practice` is the one whose name refers to practice.